**Q: What steps does Anthropic recommend for an AI-driven code modernization, in order?**

Anthropic's September 2026 article "How to prepare for AI-driven code modernization projects" lists six:

1. **Define the target**, meaning the tech stack and behavior the modernized code must have.
2. **Create the certificate**, the conditions a change must meet to count as correct.
3. **Set the promotion policy**, the path certified changes take into production.
4. **Put the prerequisites in place**: environment, CI/CD, review capacity and approvals.
5. **Build and refine the agentic workflow**, a custom Claude Code dynamic workflow that produces the changes.
6. **Run the modernization**, first proving the workflow end to end on a small partition of the codebase and then scaling.

The first four steps come before the workflow is built in step five.